**Controlling where and how a Python agent runs the Claude Code CLI**

Pointing the Python Agent SDK at a Claude Code executable in a custom location is the job of `cli_path` in `ClaudeAgentOptions`. Choosing the working directory is done with `cwd`, and both accept a `str` or `Path`. Settings, whether as a file path or as JSON written inline, are given to `settings` as a string. Those three are `None` unless set. Further arguments meant to go straight to the CLI belong in `extra_args`, a dictionary of strings to `str | None` that is empty by default.

```python
from pathlib import Path
from claude_agent_sdk import ClaudeAgentOptions

options = ClaudeAgentOptions(
    cli_path=Path("/opt/tools/claude"),
    cwd=Path("/work/project"),
)
```